**Access table: what your client can do to a workflow run's thread**

A dynamic workflow run in Claude Managed Agents (beta) does its work on session threads that the server creates as the workflow needs them. Their `type` is plain `session_thread`, but your client has fewer rights over them than the familiar type suggests.

| Action | Allowed? | Notes |
|---|---|---|
| List, read or stream the thread | Yes | Works as for any child thread. |
| Send it input | No | |
| Interrupt it by thread ID | No | Ask the agent to stop the run. |
| Archive it while its run is open | No | HTTP 400 with `error.details.error_code: "workflow_run_open"`, unless the server has archived it already. |

The last row rarely matters in practice, because archiving is the server's job. Every run thread is archived by the end of its run at the latest, and the server may do it sooner: as soon as the thread returns its result, or once the run finishes with it.

That timing affects calls the thread has left waiting on your client. If the thread is still running or still waiting on you when the server archives it, the server stops it first, and the waiting call becomes void. This can happen mid-run as well as at the end.

Two statuses are easy to confuse while observing. A run thread showing `idle` may still continue, so it should not be displayed as finished. An archived thread shows `terminated`. On the primary thread's stream, `session.thread_status_terminated` announces that a thread is done, although it leaves open whether the thread returned a result first.